A 10-15% contingency gives a campaign room for unexpected opportunities or overruns. Counting production costs alongside media spend keeps the cost of making content in the plan, and moving budget every month according to performance data avoids setting it once and forgetting it. These three practices are listed as budget optimization principles in the campaign-plan skill, which ships with the marketing plugin in Anthropic's anthropics/knowledge-work-plugins repository.